**Worked example: two failed attempts to set up Slack channels**

An administrator at a Claude Enterprise organization is adding two new Slack channels with the Claude Tag API, which is in beta under the header value `experimental-claude-tag-2026-10-21`.

The first request returns status `400` with this body:

```json
{"type": "error", "error": {"type": "invalid_request_error", "message": "settings.model: must be a model the organization is offered", "details": {"error_code": "slack_channel_set_up_settings_refused", "slack_channel_id": "slch_011CZkZmRt4vNq8sHbYw2KdX"}}, "request_id": "req_018EeWyXxfu5pfWkrYcMdjWG"}
```

She looks in `error.details.error_code` and finds a channel setup error. That tells her how far the request got: the API performed the first of its two steps, setting the channel up, and failed at the second, applying settings. The new channel is `slch_011CZkZmRt4vNq8sHbYw2KdX`, as given in `error.details.slack_channel_id`. The message blames the model setting, so she picks a model that her organization is offered and changes the channel's settings.

The second request returns status `404`. Her first thought is that the channel wasn't found, but the response has a code, `slack_channel_set_up_environment_not_found`, and this message:

```text
settings.environment_id: names no environment the organization can use
```

The missing item is the environment. This channel is also set up, and it holds no stored settings, including the ones in the request that were valid. She corrects `environment_id` and then has two options, which are to change the channel's settings or to send the setup request again. She chooses to resend setup with the complete, corrected settings.